The treasurer of a community theater has only a few months of patchy records, and he worries that an AI model asked for trends will produce confident conclusions the numbers cannot support. Anthropic's article "Best practices for prompt engineering for 2026" recommends giving the model explicit permission to express uncertainty rather than guess. It says this reduces hallucinations and increases reliability.

The method is one added sentence. The article's example prompt reads: "Analyze this financial data and identify trends. If the data is insufficient to draw conclusions, say so rather than speculating." According to the article, this simple addition makes responses more trustworthy because it allows the model to acknowledge limitations. The treasurer can attach his records, ask for trends, and end the request with that second sentence, so that saying the data is insufficient counts as an acceptable answer.